**`strict` and `best_effort` redemption modes**

`strict` and `best_effort` are the two redemption modes of fallback credit, a Claude Platform beta in which a refused request's token is sent with a retry on another model. They decide what happens when the token can't be redeemed.

| Situation | `strict` | `best_effort` |
| --- | --- | --- |
| A token check fails | 400 error, nothing billed | Served at the normal price |
| Redemption is unavailable | 529 error | Served at the normal price |